`rate_limit_error`, the Claude API error type that comes with status 429, gained a notable cause as of August 11, 2025. Some customers might encounter it after a sharp increase in API usage, because of acceleration limits on the API. Before that change, similar situations produced a different error, status 529 with the type `overloaded_error`.